`auth status --json` is the check that a corporate launcher on an SSH host must answer to support Claude Desktop's `/resume` on Amazon Bedrock. The launcher passes those arguments on and prints no `{` or `}` of its own to standard output. The answer must arrive within 33 seconds, or 15 seconds before Claude Desktop 7.37095.0. Claude Desktop checks the provider this way before it lists sessions, when the user selects one, and at the first message.